Freelancers come and go every season at an animation studio, and one producer handles each arrival, promotion and departure in the Anthropic organization by hand. A developer offers to build a small internal chat command that does the three chores.

Each maps to one call in the Claude Platform Admin API, available in Python SDK releases from August 26, 2026 on under `client.beta.organization`:

```python
client.beta.organization.invites.create(email="user@example.com", role="developer")
client.beta.organization.users.update("user_...", role="developer")
client.beta.organization.users.remove("user_...")
```

The first line invites a person by email address with a role. The second changes an existing member's role, and the third removes the member from the organization. Those last two identify the person by user ID. An Admin API key (`sk-ant-admin...`) in `ANTHROPIC_API_KEY` or an `org:admin` OAuth token in `ANTHROPIC_AUTH_TOKEN` is picked up automatically by the default client.